The demo is tomorrow, and a consultant's web app that ran well locally now fails to load its pages properly once it is published on Domino. She suspects a setting related to how requests are routed, but she cannot tell which file is at fault.

One command in the Domino Data Lab plugin for Claude targets this kind of trouble:

```
/domino-debug-proxy
```

The command debugs Domino proxy and routing issues for web applications. It works by analyzing three files for misconfigurations: `vite.config.js`, `package.json`, and `app.sh`. Since her doubt is about which file holds the wrong setting, a check across all three is what she needs. The plugin that provides the command is listed in the Claude marketplace at claude.com/marketplace/plugins/dominodatalab.